Limiting what a wrong action can touch starts with deciding what lives next to the desktop Claude is operating. Keep the API key and the program that calls the Messages API out of it. Leave out credentials and host-mounted directories, and block network access to every host the task doesn't use. Don't share the environment between sessions either. Together these choices describe the dedicated per-session container recommended for computer use with Claude.